An IP specialist is opening a file for a returning client and picks the same short name that the firm used for a job it finished earlier. She wonders whether the new file will collide with the old one.

In the ip-legal plugin from Anthropic's claude-for-legal repository, that short name is the matter's slug. Slugs are lowercase with hyphens, as in `acme-trademark-2026`, `zenith-dmca` and `novacorp-fto`. When she runs

```
/ip-legal:matter-workspace new zenith-dmca
```

the matter-workspace skill tells Claude to confirm first that the slug is not already present in `matters/<slug>/`, where open matters live, or in `matters/_archived/<slug>/`, where closed ones are kept. If the slug is reused in either place, Claude is to ask her to pick a different one. Because the check covers the archive, the finished job's name counts as taken.